**Must I write my own pagination to export every Claude workspace from Python? I'm worried about missing some.**

The Anthropic Python SDK pages for you. Iterating over the result of the Admin API's list call fetches more pages as needed, so `limit` sets the page size and doesn't cap the total:

```python
import anthropic

client = anthropic.Anthropic()  # Admin API key in ANTHROPIC_API_KEY

workspaces = client.organization.workspaces.list(limit=10, include_archived=False)
rows = [(workspace.id, workspace.name) for workspace in workspaces]
print(len(rows))
```

If 35 workspaces match, `rows` has 35 entries, fetched 10 at a time. One workspace is easy to miss, though: List Workspaces omits your organization's default workspace unless you pass `include_default=true`. The `include_archived=False` argument in this example also leaves archived workspaces out of the export.